**Anyone have a minimal Python wait function for Compliance API rate-limit 429s?**

This one covers both cases:

```python
def wait_seconds(headers, attempt):
    """attempt is 0 for the first retry."""
    value = headers.get("retry-after")
    if value is not None:
        return int(value)
    return min(2 ** attempt, 60)
```

When the 429 carries `retry-after`, sleep for that many seconds. When the header is absent, for example because an intermediary stripped it, use exponential backoff: 1 second, then 2, 4, 8 and so on, capped at 60.

After sleeping, retry with the pagination cursor (your position in a paged list) unchanged. The refused request returned no data, so the cursor from the last successful page is still the correct one.